**What values do I put after the colon when filtering artifacts by type, sharing or user? Would "markdown" or an email address work?**

Neither matches the expected forms. On the Claude API's beta Get Artifact Activity endpoint (`GET /v1/organizations/analytics/artifacts`), `filter[]` entries are `dimension:value` pairs, and these three dimensions take specific values:

- `artifact_type` takes a canonical artifact MIME type, such as `text/markdown`, or the word `other`.
- `is_shared` takes `true` or `false`.
- `user_id` takes a tagged user id, which starts with `user_...`, in the form that responses emit.

For unshared Markdown artifacts, send `filter[]=artifact_type:text/markdown` together with `filter[]=is_shared:false`. For one member, copy the `user_id` value from an earlier response row and use it as `filter[]=user_id:` followed by that id.